Get Project Tag Key is a beta Claude API endpoint that retrieves a single tag key. The key is identified by the `{project_tag_key_id}` segment of the path, and the method is GET. Archiving does not put a key out of its reach: the endpoint retrieves the tag key whether it is archived or not. It belongs to the Apps section of the organization reference.

```
GET /v1/organizations/apps/project_tag_keys/{project_tag_key_id}
```